Management of a single Slack channel's Claude-in-Slack configuration can be handed to an organization member by an org owner or admin, and taken back later. In the Compliance API's activity list (GET `/v1/compliance/activities`), the handover is `ccr_channel_manager_added` and the removal is `ccr_channel_manager_removed`. A separate event covers Claude's Slack app entering a public channel because an organization administrator asked for it, and its activity type is `ccr_slack_channel_joined`.